**Skills in the Deepline plugin. Names, please.**

The Claude marketplace listing for the Deepline plugin includes these skills: account-signals, build-tam, build-view, clay-to-deepline, deepline-ads-audiences and deepline-analytics. Briefly, account-signals watches companies on a watchlist, build-tam builds a Total Addressable Market list, and build-view shares results through a fixed URL. The clay-to-deepline skill migrates tables and workflows to Deepline, deepline-ads-audiences creates ad audiences for Google or Meta, and deepline-analytics answers business analytics questions with Deepline.